You signed in as an admin with the `ant` CLI and exported the token, yet calls to the Claude Admin API are not using it. Check whether the shell still defines an API key, because the Anthropic SDK and the CLI choose the key over the `org:admin` token. Running `unset ANTHROPIC_API_KEY` removes the conflict. From then on, each SDK or CLI call in that shell sends the value of `ANTHROPIC_AUTH_TOKEN`, regardless of the active profile.